**The testdino-sessions skill**

TestDino is a service whose plugin connects Playwright, CI/CD and AI coding agents to a team's test data through the TestDino MCP server. The plugin is published in the anthropics/claude-plugins-community GitHub repository, and one of its skills, testdino-sessions, is devoted to exploratory testing sessions. The skill applies when a user wants to browse, inspect, create or update those sessions, and it covers four tools: `list_sessions`, `get_session`, `create_session` and `update_session`.

The skill gives Claude a preferred order for calling them. When the `projectId` is not known, the first call is to `health`. Discovery comes next, through `list_sessions`, which finds sessions by state, status, session type, assignee, release or tags. Once a single session is of interest, `get_session` shows it in detail. Changes come last and go through `create_session` or `update_session`.

Four sample requests in the skill show the kind of work it is meant for:

- "list exploratory sessions in a project"
- "create an exploratory session for auth regression"
- "assign a session to alice@example.com"
- "update session state to under review"

The first of these only reads data and belongs to the discovery step. The second makes a new session. The third and fourth alter a session that already exists, one by naming its assignee with an email address and the other by moving it to a different state.